**Choosing among the Compliance API's local session endpoints**

Three GET endpoints in Anthropic's Compliance API deal with local sessions, which are sessions run in a Claude app on a user's own computer under an organization account. The right one depends on what the caller wants back.

*When the goal is many sessions,* call `GET /v1/compliance/apps/sessions/local`. This endpoint lists local sessions across the organizations the key may read. It is the only one of the three whose path needs no session identifier.

*When the goal is one particular session,* call `GET /v1/compliance/apps/sessions/local/{local_session_id}`. The `{local_session_id}` placeholder is replaced with the session's identifier, and the endpoint retrieves that single local session.

*When the goal is the transcript,* call `GET /v1/compliance/apps/sessions/local/{local_session_id}/messages`. This reads the transcript of one local session. By default the order is oldest-first, so the earliest messages come before the later ones.

The table below sets the three side by side.

| Wanted | Path | Identifier in path |
|---|---|---|
| A list of local sessions | `/v1/compliance/apps/sessions/local` | No |
| One local session | `/v1/compliance/apps/sessions/local/{local_session_id}` | Yes |
| One session's transcript | `/v1/compliance/apps/sessions/local/{local_session_id}/messages` | Yes |

Each path extends the previous one. Adding the identifier moves from the collection to a single session, and adding `/messages` moves from that session to its transcript.